**A newer model doesn't always get the 300K batch ceiling**

Claude Opus 5.5 and Sonnet 5.5 can reach 300K output tokens in batches, yet Claude Opus 5.6 and Sonnet 5.6 cannot. Mythos Preview, Opus 4.5 and Haiku 4.5 lack the option as well. The higher ceiling also exists for Opus 5, 4.8, 4.7 and 4.6, Sonnet 5 and 4.6, and Haiku 5.5. The Claude API feature behind it is extended output, which is a beta and raises the limit in batches.